**`error_code()` in Rust and `error.details.error_code` elsewhere**

`error_code()` is the method to call on an API error in the Anthropic Rust SDK when the Admin API refuses a customer-owned storage request for Enterprise Frontier Safeguards (beta). Rust needs it because the text of its error doesn't contain the response body. In the Python, TypeScript, C#, Go, Java, PHP and Ruby SDKs, the failed call's error text carries the entire body, and the code sits inside it at `error.details.error_code`.